Resumable Messages (beta, Claude API) does not attach a resumption token, the value for continuing a turn, to every stopped response. A compaction request never receives one. Nor does a response whose resuming request would exceed the request size limit or the context window. A short response may or may not get a token, and further conditions beyond these can prevent one as well.